Built-in and MCP tool calls get approved without trouble in a dance studio's enrollment assistant, yet the studio's own "move student to another class" function hangs whenever it needs permission. The SDK is supposed to be executing that function.

The cause is a missing case. The basic Claude Managed Agents stream loop in TypeScript confirms only `agent.tool_use` and `agent.mcp_tool_use`. The session tool runner (`client.beta.sessions.events.toolRunner`) runs allowed custom calls but sends no confirmations, so the loop's `ask` branch must cover `agent.custom_tool_use` too:

```typescript
case "agent.custom_tool_use":
case "agent.tool_use":
case "agent.mcp_tool_use":
  if (event.evaluated_permission === "ask") {
    await client.beta.sessions.events.send(session.id, {
      events: [{
        type: "user.tool_confirmation",
        tool_use_id: event.id,
        result: (await approve(event)) ? "allow" : "deny",
      }],
    });
  }
  break;
```

The developer writes `approve()`, which should deny when the run is unattended. The loop only confirms; running the tool stays with the runner. Use the latest SDK, since an older runner can run a denied call.